A cruise line's IT team has an export of employee names from HR and plans to loop over it, asking for each person's Claude cap one at a time and merging in spending from somewhere else.

For a Claude Enterprise organization, one Spend Limits API endpoint replaces that loop. `GET /v1/organizations/spend_limits/effective` returns every current member along with three things: the resolved limit, the `source` it resolved from (such as a per-user override or the organization default) and the period-to-date spend. No outside list of employees is needed to drive it.

The call requires an Enterprise Admin API key with the `read:spend_limits` scope. That scope also covers `GET /v1/organizations/spend_limits/{spend_limit_id}`, which reads a single spend limit by ID, so a read-only report needs no write scope. Claude Platform (Claude Console) organizations can't use either endpoint.